"Deploying Claude Enterprise with Confidence" on Claude Academy teaches learners to make and defend the five configuration decisions of a Claude Enterprise rollout: Structure & Identity, Access, Governance, Spend, and Visibility. By the end, they can choose among the options for each decision while weighing what it costs to change their mind later. They can also predict how a change to one setting cascades across the others.